**Q: I assumed Claude would accept any spec-compliant auth flow, so my plan was to have users paste in a bearer token. That works, right?**

No. According to the auth reference of Anthropic's `build-mcp-server` skill (mcp-server-dev plugin), Claude's MCP client supports only a specific set of auth types, and not every spec-compliant flow works. User-pasted bearer tokens (`static_bearer`) are not supported, and neither is a pure machine-to-machine `client_credentials` grant without user consent.

The supported types are:

- `oauth_dcr` (OAuth with Dynamic Client Registration)
- `oauth_cimd` (OAuth with a Client ID Metadata Document)
- `oauth_anthropic_creds`
- `custom_connection`
- `none`, meaning authless

The full reference is at https://claude.com/docs/connectors/building/authentication.